An art director on a perfume campaign has a photo of a model holding a crystal between her teeth, and the final shot must show it gone. Can the prompt simply say so? The QuickDesign skill's narrative-arc reference says that each segment's action description normally covers prop and accessory state implicitly, because Seedance, the video model (QuickDesign lists Seedance 2.0), follows the prescribed action. If the line says "she bites the crystal", the crystal is present.

The exception applies to this shot. When the desired state conflicts with the reference image, the reference image wins. According to the skill, Seedance treats that image as a strong visual anchor, not just a style hint, so "mouth is now empty — no crystal visible" cannot reliably override a picture showing the crystal in the mouth. For a significant contradiction, the skill says to generate a state-matched reference for that segment with nano-banana-2.